A bicycle repair shop wants Claude to look at photos of worn parts. Some pictures arrive as raw uploads from a phone, some sit at public web addresses, and others already have a file ID. Casper planned to convert everything to one format first.

The Claude Messages API accepts all three through the image content block, which has `type: "image"` and a `source`. A `base64` source carries `data` and a `media_type` of `image/jpeg`, `image/png`, `image/gif` or `image/webp`. A `url` source carries `url`, and a `file` source carries `file_id`.

```json
{"role": "user", "content": [
  {"type": "image", "source": {"type": "url", "url": "https://example.com/chain.jpg"}},
  {"type": "text", "text": "Does this chain look worn?"}
]}
```

For phone uploads, Casper uses `{"type": "base64", "media_type": "image/jpeg", "data": "..."}` as the `source`. A base64 upload in any other format has to be converted to one of the four listed types.